Estimators at a roofing contractor upload a fresh draft of a bid each time the numbers change, and Claude reviews only the newest one. Months later the superseded drafts are all still stored, since nothing in the TypeScript backend ever removed them.

That is the Claude Files API's normal behavior: a file persists until it is deleted, unless it was uploaded with an optional expiry. Removing an old draft is one call with its ID, and deleting is free:

```typescript
import Anthropic from "@anthropic-ai/sdk";

const client = new Anthropic();

await client.files.delete("file_011CNha8iCJcU1wXNR6q4V8w");
```

For future drafts, `expires_in_seconds` (3,600 to 7,776,000) can be set at upload and can't be changed afterward. A message that references an expired file fails, and expiry isn't a guaranteed-deletion control. These calls need SDK 0.119.0 or later and no beta header. The Files API isn't offered on Amazon Bedrock or Google Vertex AI.